**Five mistaken assumptions about offering ZDR to your customers on Claude Platform**

Teams that plan to pass zero data retention (ZDR) on to their own customers ("end customers") can go wrong in the following ways.

**"Ineligible customers can keep ZDR until we sort things out."** On the models that the eligibility check covers, end customers who aren't eligible must get standard data retention. The check applies to certain models, not all of them.

**"Accepting the terms in one organization affects only that organization."** Accepting the Platform Zero Data Retention terms in one linked organization can also turn on ZDR in the others. Separate the traffic in every organization that offers ZDR before accepting. Unlinked organizations each need their own acceptance.

**"Everyone needs these terms, and linking organizations is easy to reverse."** A company that accepted ZDR terms earlier, or that has only non-promptable offerings, might not need them. A link offered by the Verification Portal can't be undone by you. Ask the Anthropic account team first in each of these cases.

**"If the portal shows no terms, there's nothing to accept."** Missing terms are a reason to contact the account team before continuing. On Claude Models on Google Cloud (Google managed), a project might first need to be linked for **Customer use**, and the account team can say which one.

**"The Claude Code prompt works in any setup."** After `claude update`, running `/claude-api customer-zdr-eligibility` in the repository that builds your requests has Claude Code write the eligibility check. It fails to work through a cloud platform, through a Claude apps gateway, or with telemetry off. Keep end-customer names and Anthropic's eligibility list out of Claude Code.